Monitoring, evaluating and assessing survey insights, and communicating the "so what" to external stakeholders, remain human jobs at Pacific Community Ventures even though Claude has brought analysis time "down massively." That account of the division of labor comes from the community lender's CEO and President, Bulbul Gupta, speaking in an Anthropic case study about research done with AIKKA, the lender's voice survey tool built on Claude Opus.